Mei runs two Claude Code marketplaces for her test-generation plugin, one pointing at a `stable` branch and one at `latest`. She pushes to `latest` daily, yet her early testers keep seeing last month's behavior. Both branches carry the same `plugin.json`, with a release number she hasn't touched.

With release channels like these, Claude Code detects updates by comparing versions. A ref (the branch or tag an entry points at) that moves without a version change leaves users on their cached copy, and that is what happened to her testers.

Two setups work. She can give the two refs different `plugin.json` versions and change the version whenever a ref moves to a new release. Or she can omit `version`, leaving it out of both `plugin.json` and the marketplace entries, so the commit SHA distinguishes the two. Mei pushes often, so she omits it.